**Q: The docs for the Zoom Plugin for Claude mention "standalone" and "supercharged." What's the difference?**

Those are the two modes of the Zoom Plugin, a partner-built plugin in Anthropic's `knowledge-work-plugins` repository. In standalone mode, Claude works from the Zoom skills and reference material bundled with the plugin. In supercharged mode, Claude can also use the bundled Zoom MCP servers, which are defined in the plugin's `.mcp.json` file and give it live tool access. Supercharged mode adds to standalone mode without replacing it: the skills and references remain available, and the MCP servers come on top of them. Those servers expect bearer tokens, supplied through environment variables.